**Which log events tell me someone changed the org-wide Claude mobile restriction? And can I see who got blocked?**

On Enterprise plans, a change to the organization-level Mobile app restriction setting appears in your audit logs as one or more of these events:

- `org_public_mobile_apps_enabled`
- `org_public_mobile_apps_disabled`
- `org_managed_mobile_apps_enabled`
- `org_managed_mobile_apps_disabled`

The Compliance API records the same kind of change under a single event name, `claude_organization_settings_updated`.

You can't see who got blocked, because individual blocked attempts aren't logged. The records show changes to the setting, and a user opening a blocked Claude Mobile app produces no entry.